**Coteach: Math Diagrams for K-12 Teaching in Claude**

Coteach is a plugin listed in the Claude marketplace. Its audience is K-12 math educators, meaning teachers of mathematics from kindergarten through twelfth grade, and its purpose is to help them create classroom-ready diagrams directly in Claude. The listing's one-line summary reads: "Create classroom-ready K-12 math diagrams in Claude."

The exchange starts with ordinary words. An educator describes the visual that is needed in plain language, and Coteach generates up to four separate math diagrams. Four is an upper limit, so a description may yield fewer.

According to its Claude marketplace listing, Coteach is useful in four areas of a teacher's work:

- lesson planning
- worksheets
- practice problems
- visual scaffolds

A visual scaffold is a picture that supports a student's understanding of a mathematical idea. The listing gives six examples of such scaffolds: number lines, tape diagrams, arrays, area models, coordinate planes, and fraction models. It introduces them with the words "such as," which marks them as examples of the category.

These points fit together in practice. A teacher preparing a worksheet on fractions could describe a fraction model in everyday wording, receive as many as four separate diagrams from Coteach, and do this work without leaving Claude.